Claude Fable 5.2, called with `claude-fable-5-2`, costs $8 per million input tokens and $40 per million output tokens, twice the $4 and $20 of Claude Opus 5.6. Both models are rated Moderate for comparative latency. Fable 5.2 is picked over Opus 5.6 in two cases: the work involves demanding reasoning or long-horizon agentic tasks, or evals on Opus 5.6 still fall short after effort has been raised. Organizations using zero data retention should look at the data retention requirements before adopting it.